**Q: For my MCP server's evaluation I wanted a question like "create an issue, then report its number." Would the mcp-builder skill accept that?**

It would not, because creating an issue is a write operation. Anthropic's mcp-builder skill sets six requirements for each question used to evaluate an MCP (Model Context Protocol) server:

- **Independent**: not dependent on other questions
- **Read-only**: only non-destructive operations required
- **Complex**: needs multiple tool calls and deep exploration
- **Realistic**: based on real use cases humans would care about
- **Verifiable**: has a single, clear answer that can be verified by string comparison
- **Stable**: the answer won't change over time

The skill says to ensure that each question has all of these properties.